**Added Gong as a connector in Claude Tag. Anything else to install?**

Yes, add the Gong plugin from Anthropic's plugin marketplace as well. The connector supplies Claude's credential for Gong's HTTP API, and the plugin is the piece that lets Claude know how to call that API. The two are meant to be used together. You add the plugin on the Claude Tag **Skills and plugins** tab in the admin settings, found at claude.ai/admin-settings/claude-tag?access=plugins. That is a different tab from **Claude's connectors**, where you entered the access key and secret.